An hour ago, a greenhouse assistant's shell command scrambled two rows in its local watering chart. The grower's developer knows the master chart is protected and is waiting for the local file to heal itself. The agent keeps reading the scrambled rows.

The chart belongs to a Claude Managed Agents (beta) memory store attached with `read_only` access, and the sandbox is self-hosted. That access level blocks uploads, but a `bash` command can still change the working copy under `/mnt/memory/`. The worker, the process serving the session, does not restore the file on its own. Later tool calls read the changed file for as long as the worker serves that session.

One event does replace it. If that file gets a new version in the Anthropic-hosted store during that time, the worker's next sync overwrites the local file with that version.